A Ruby job queue tags customer-support tickets with Claude, and its author rescues everything in one block, then parses messages to sort bad requests from server trouble. The Anthropic Ruby SDK makes the parsing unnecessary, because Claude API statuses have their own classes in the `Anthropic::Errors` module:

- 400: `BadRequestError`
- 401: `AuthenticationError`
- 403: `PermissionDeniedError`
- 404: `NotFoundError`
- 409: `ConflictError`
- 413: `ContentTooLargeError`
- 422: `UnprocessableEntityError`
- 429: `RateLimitError`
- 504: `GatewayTimeoutError`
- 529: `OverloadedError`
- Every 5xx, such as 500, 504 and 529: `InternalServerError`

The job can rescue `BadRequestError` to flag a malformed request and `InternalServerError` for server failures. Rescuing a class also catches its subclasses, so a dedicated clause for `OverloadedError` or `GatewayTimeoutError` goes above the one for `InternalServerError`.